Code Review, the feature that has Claude review GitHub pull requests on Team and Enterprise plans, is turned on by an Owner or a Claude Ship admin of the Claude organization. Setup includes installing the Claude GitHub App and making three choices: which repositories get reviewed, which review level applies (the setting for how thorough each review is), and when reviews run.